# Glossary: five terms from the Anthropic Python SDK

**`APIResponse`.** This is the object you get back when you call a Claude API method through the `.with_raw_response` property, which exposes the raw HTTP response. Its `.http_response` attribute holds the underlying `httpx2.Response`. The async client's counterpart is `AsyncAPIResponse`, where four methods must be awaited: `.parse()`, `.read()`, `.text()`, and `.json()`.

**`ANTHROPIC_LOG`.** Setting this environment variable to `info` or `debug` enables the SDK's logging, which uses the standard library `logging` module. With `info` you get one line for each request. With `debug` the request bodies are logged as well, so prompts show up in the output. Credentials can show up too, so keep debug logs private.

**`extra_query`, `extra_body`, `extra_headers`.** These request options explicitly send a parameter beyond the typed ones. If the name matches a documented parameter, the `extra_` value overrides it. For security reasons, feed them trusted input data only.

**`model_fields_set`.** A response exposes this attribute so that you can interpret a `None`. A documented response field reads as `None` in two situations: the API sent `null`, or the API left the field out. Once you have found that `response.stop_sequence is None`, check membership:

```python
if response.stop_sequence is None:
    if "stop_sequence" not in response.model_fields_set:
        print("field was not in the response")
    else:
        print("field was null")
```

**`TypedDict` and Pydantic model.** These are the two halves of the SDK's type system. Nested request parameters are declared as `TypedDict` types, and responses arrive as Pydantic models. A response model carries conversion helpers: for a `message` returned by `client.messages.create(...)`, `message.to_dict()` produces a dictionary and `message.to_json()` produces a JSON string.